# The prefix check and the messages a thinking block came after

Claude models with preserved thinking compare each thinking block sent back to them with the conversation that produced it. This comparison is the prefix check, and Claude Fable 5.1 (`claude-fable-5-1`) is the first model to perform it.

Shortening a conversation changes what comes before the turns you keep. With on-demand compaction in the Claude API (beta, header `compact-2026-09-04`), the check accepts the substitution because the API wrote the summary, so kept thinking can stay valid when the conditions for kept turns are met. A summary written by application code gets no such acceptance. It has replaced the messages that the thinking followed, so the thinking in every turn kept after it fails. The rule holds wherever the prefix check runs, whether or not the application uses on-demand compaction, and the way to keep that thinking is to have the API write the summary.

Three other kinds of turn fail for the same reason:

- turns kept by pausing after compaction at a token threshold
- turns Claude produced while your code was summarizing in the background
- turns that remain after a cut

Such turns can still be sent, in one of two ways. The first is to delete their `thinking` and `redacted_thinking` blocks and leave all their other blocks in place. The second is to set `thinking.block_binding.prefix_mismatch_behavior` to `"drop_block"` on every request that includes them, which requires the `thinking-binding-controls-2026-08-01` beta header. On Claude Sonnet 5.5 and Claude Haiku 5.5, `block_binding` works only with `thinking: {"type": "adaptive"}`.

Neither option recovers the reasoning. The model reads those turns without their thinking, and output tokens can increase.